**Q: Which Claude models give the steepest discount on cached reads relative to their input price?**

Claude Fable 5.2, Claude Mythos 5.2, Claude Fable 5.1 and Claude Mythos 5.1 do: their prompt cache hits and refreshes are priced at 0.025x the base input price. The next tier is 0.05x, which covers Claude Opus 5.6, Claude Opus 5.5, Claude Sonnet 5.6 and Claude Sonnet 5.5. All other models use the standard 0.1x multiplier. That group includes Claude Fable 5, Claude Mythos 5, Claude Opus 5, Claude Sonnet 5 and the Haiku models, so the exact version matters more than the family name. The Mythos models named here have limited availability.